**Q: With Claude's beta Messages API, I can pass the arguments of an incomplete tool call straight to a JSON parser, right? The field is JSON, after all.**

No, that parse can fail. In a `BetaIncompleteToolUseBlock`, the `partial_json` field is a string holding the input so far. It can be empty, and it can be invalid JSON.

```json
{
  "type": "incomplete_tool_use",
  "name": "close_tab",
  "tool_use_id": "example_id",
  "toolset_name": "browser",
  "partial_json": "{\"tab_id\": "
}
```

Besides `partial_json`, the block has `type: "incomplete_tool_use"`, a `name`, a `tool_use_id` and a `toolset_name`, which is a string or null. An optional `caller` field says which party invoked the tool call: the model directly, or a server tool on its behalf.